The `predefined_agents` list under `workflows` is one of two places where a dynamic workflow run in Claude Managed Agents (beta) finds its agents. A dynamic workflow is written by the session's agent, which also decides when to start a run. Each thread of that run, meaning a context-isolated event stream with its own history, executes either an agent from `workflows.predefined_agents` or an agent that the workflow defines. With no list, the workflow defines all of them. The server creates the run's session threads as the workflow needs them.